**Access paused in Claude for Government: finding the reset time**

When a Claude for Government user fills a usage limit, access stops for a while and the pause lasts until that limit resets. To learn when the reset comes, or to see how much allowance is already spent before reaching a limit, sign in to the web portal in a browser (the agency's address plus `/gateway`) and open the Usage page.